An application on Claude Opus 4.6 that moves to adaptive thinking and then reverts to a token budget will see two prompt cache misses, one on the request after each switch. Its prompt text may be unchanged both times. The explanation is that the Claude API treats the thinking settings as part of the cached prompt, so going from `"enabled"` with `budget_tokens` (extended thinking, deprecated on this model) to `"adaptive"`, or the reverse, alters what was cached. Claude Sonnet 4.6 behaves the same way. A return to the budget should be made between turns.